**I'm new to the Claude app and I'm meeting a French-speaking neighbor tomorrow. How do I get Claude to translate between us? Do I just ask it in a chat?**

Yes, asking in a chat is how you start it. Anthropic's instructions for live translation, the beta announced on December 17, 2026 in which Claude translates out loud for two people sharing one phone, have three steps. First, update the Claude app on your phone. Next, start a chat. Then ask Claude something like "Help me talk with someone who speaks French." That sentence is an example request, so similar wording is fine. The beta runs on iPhone and Android for Pro, Max, and Ultra plans. Anthropic also advises telling your neighbor that Claude is translating and double-checking anything important, since it can make mistakes.